**Q: Our monorepo is enormous, and every git worktree Claude Code makes eats a ton of disk. Also, can I have them start from my current commit? Any knobs for this?**

The `worktree` group of Claude Code settings configures how git worktrees get created, and three of its keys match what you're asking for. For size, `worktree.sparsePaths` checks out only the directories you need in each worktree, and `worktree.symlinkDirectories` symlinks large directories into each worktree so they aren't duplicated. For the starting point, `worktree.baseRef` decides whether new worktrees branch from the remote default branch or from your local HEAD.

All of these work in any settings file: user (`~/.claude/settings.json`), project (`.claude/settings.json`), local (`.claude/settings.local.json`) or managed settings from your organization.